**Q: I've copied the template for my own agent-sdk-workshop breakout, and I figured I'd start on the system prompt in `config.py` and write the README at the end. Is that the right order?**

Reverse the first part. For a new breakout (a use-case agent in Anthropic's agent-sdk-workshop repository), design the scenario and write it in the README before touching the config. Decide three things:

1. **The agent's job**, in one sentence, such as "Triages incoming support tickets" or "Diagnoses production incidents."
2. **The data it needs.** Ask what a human doing this job would have open on their screen.
3. **The interesting judgment call**, meaning a scenario where the obvious move is wrong and a well-prompted agent catches it.

Mock data comes next, and the starting config follows it.